**Does it matter which AWS account or region my KMS key lives in?**

*Our security team keeps KMS keys in a separate AWS account. I assumed I could create the customer-managed key for Claude Platform on AWS there, in whatever region they like. Is that fine?*

No, both the account and the region are fixed for you. For customer-managed encryption keys (CMEK) on Claude Platform on AWS, you create the AWS KMS key inside the AWS account that hosts your Claude organization. The key's region must also match the region of the workspace you plan to attach it to. Find out the workspace's region first. Then switch the AWS KMS console to that region before clicking **Create key**, or pass that region as `--region` to `aws kms create-key` if you use the AWS CLI.